**Private key rules for certificate client authentication**

Certificate client authentication is the Claude apps gateway mode, set with `oidc.token_endpoint_auth_method: private_key_jwt`, in which the gateway proves itself to an identity provider with a certificate instead of a client secret. It requires Claude Code v2.1.284 or later on the gateway server. The private key must be RSA, unencrypted, at least 2048 bits long, and in PKCS#8 or PKCS#1 PEM form. The gateway refuses to start with any key that misses one of these conditions.